`cargo new claude-quickstart` scaffolds the Rust project for a first Claude API call, and `cd claude-quickstart` enters it. Two `cargo add` commands complete the setup. The first pulls in `anthropic`, the crate that holds the Anthropic Rust SDK. The second pulls in `tokio`, the async runtime, with its `macros` and `rt-multi-thread` features turned on.

```bash
cargo new claude-quickstart && cd claude-quickstart
cargo add anthropic
cargo add tokio --features macros,rt-multi-thread
```